**Q: I have about 600,000 words of reports. Will that fit in a 1M-token Claude context window?**

It depends on the tokenizer, the component that splits text into tokens. On the current tokenizer, introduced with Claude Opus 4.7, 1M tokens is roughly 555k words or 2.5M Unicode characters, so 600,000 words would probably be too much. Models before Claude Opus 4.7 fit about 750k words in 1M tokens, and by that older ratio your reports would have fit. The other common estimate is that 200k tokens is roughly 150k words. All of these figures are approximations, so check which model you're targeting and leave some margin when your text is close to the limit.